**Q: Which Zapier tools find an app, switch an action on, and switch it off?**

The build-connector skill's Zapier reference in Anthropic's Small Business plugin describes three tools on Zapier's MCP server for this. `discover_zapier_actions` searches Zapier's app catalog, and its `app` parameter is a free-text query. `enable_zapier_action` turns on an action for an app, using the `selected_api` identifier that `discover_zapier_actions` returned; for Gmail that value is `GoogleMailV2CLIAPI`. `disable_zapier_action` removes an action, and the reference describes it as the trim step after every enable, used to turn off whatever the approved scope didn't name.